`-p <name>` lets you stop additional Docker Compose projects when a host leaves a Claude Enterprise MCP tunnel. First, in the install's deployment directory, stop the tunnel client and remove the containers, and take any daily renewal of this install off the host's schedule:

```bash
docker compose stop tunnel-client && docker compose down
```

If `docker compose ls -a` shows other projects from that directory, repeat the command for each, with the flag after both uses of `docker compose`:

```bash
docker compose -p <name> stop tunnel-client && docker compose -p <name> down
```